**Nowhere to paste the key**

Mei-Ling tried Claude Desktop on 3P on her own computer with a key generated in the AWS Console under **Claude Platform on AWS > API keys**. It worked, so she wants to roll the same key out to her accounting firm through the Enterprise Admin Console.

The Enterprise Admin Console doesn't store API keys. A Claude Platform on AWS connection configured there uses one of three values for **Credential kind**:

- **Interactive sign-in** is AWS sign-in, where each person signs in through IAM Identity Center with no AWS tools on the device.
- **Cloud vendor profile** uses an AWS profile, a named profile on each device, which suits developers who already use the AWS CLI.
- **Helper script** uses a script on each device that prints the key.

Her accountants have no AWS tools installed, so Mei-Ling prepares AWS sign-in and selects **Interactive sign-in**.